# Code review: an MCP server's URL elicitation handling

The server under review is checked against SEP-1036, the Final Model Context Protocol (MCP) proposal created 2025-07-22 that defined URL mode elicitation, where a server directs the user to an external URL. The proposal is kept as a historical record, and the current specification has the final word.

**Comment 1: the link is in the wrong place.** The draft puts an authorization link inside the `message` of a `mode: "form"` request. Form mode disallows URLs; they belong only in the `url` field of a URL mode request. A client could decline to make a form mode link clickable, as a defense against malicious servers. Switch to `mode: "url"` and supply all three required strings: `url` (the destination), `elicitationId` (a unique identifier) and `message` (a human-readable reason).

**Comment 2: the error entry lacks an ID.** The draft returns `URLElicitationRequiredError` with an entry that has no `elicitationId`. Every item in `error.data.elicitations` MUST be URL mode and MUST include one. The corrected `error` object:

```json
{
  "code": -32042,
  "message": "This request requires more information.",
  "data": {
    "elicitations": [
      {
        "mode": "url",
        "elicitationId": "550e8400-e29b-41d4-a716-446655440000",
        "url": "https://oauth.example.com/authorize?client_id=abc123&response_type=code&...",
        "message": "Authorization is required to access your Example Co files."
      }
    ]
  }
}
```

**Comment 3: `-32042` is overused.** The draft also returns this code for unrelated failures. A server MAY return it when a request cannot proceed until a URL mode elicitation is done, and MUST NOT return it in any other case.

**Comment 4: completion is broadcast.** The draft sends `notifications/elicitation/complete` to every connected client. It MUST go only to the client that initiated the elicitation request, and it MUST carry the `elicitationId` from the original `elicitation/create`. Clients MUST ignore IDs that are unknown or already completed.